A construction firm tells its estimating-software vendor that it applied to Anthropic weeks ago, yet the vendor's check still doesn't show a go-ahead. The firm is an end customer seeking zero data retention (ZDR), and the data retention exemption status on its Claude API user profile isn't `active`. Because the response states no reason, Claude Platform prescribes this order of checks:

1. Ask the firm whether its application is in review, declined, or still approved.
2. Ask whether it linked the user profile to the organization that Anthropic approved.
3. Confirm that the vendor meets every prerequisite, such as a Legacy ZDR arrangement, accepted the Platform Zero Data Retention terms, and set the profile's `access_type` to `application`.
4. If the firm is approved and the status still isn't `active`, ask the account team to have Anthropic check the user profile.

Meanwhile, the firm's requests remain in the workspace with 30-day retention.